Starting a Code session in Claude Desktop on third-party (3P) without picking a folder gives it a private working folder. Deleting the session by hand removes that folder and its files roughly a week afterward, while automatic deletion of idle sessions deletes both together. Two exceptions apply. Folders still used by another session are kept. Folders where a scheduled task runs are kept unless automatic deletion removes the session, and where `codeSessionRetentionDays` is set, only while the task was created or last ran within that period. These folders are in `scratch-workspaces/` under the application-data directory.